Marisol keeps doubling up her Claude Code permission rules, one for a command with arguments and one for the command alone, in case the wildcard version demands something after it.

For most of her rules the second entry is unnecessary. In a Bash rule, a `*` at the end with a space before it also matches the bare command: `Bash(ls *)` matches `ls`, `Bash(npm run *)` matches `npm run`, and `Bash(git log *)` matches `git log`.

The exception concerns rules with more than one wildcard. The bare-command match holds only when the trailing `*` is the rule's only `*`. `Bash(* --help *)` has two, so it matches `npm --help x` but not `npm --help`. Marisol can delete the duplicates for her single-wildcard rules and should check separately any rule that carries a second `*`.